`read:ip_allowlist` grants view-only access to an organization's IP allowlist, while `write:ip_allowlist` grants reading and replacing together. An Enterprise Admin API key that holds the write scope therefore has no need for the read scope as well. Both scopes apply to the IP allowlist endpoints of the Admin API, which are in beta.